# Kubernetes and Docker Compose compared: reinstating the idle limit

Both deployment styles of self-hosted Claude Managed Agents disable idle cleanup during a rollback to an earlier release. Idle cleanup removes a session's `/workspace` files after a set idle period. Reinstating it differs in the setting and the command, while the preconditions are shared.

| | Kubernetes | Docker Compose |
| --- | --- | --- |
| Setting | `dispatcher.retentionDays` | `CMA_SANDBOX_WORKSPACE_KEEP` |
| File to edit | The running release's sandbox values files | The running release's `.env` |
| Value | The values recorded before the rollback | The recorded value, or no line at all if you added it for the rollback |
| Command | The sandbox chart's `helm upgrade` | `docker compose up --build -d` |
| Where it runs | From the running release's archive, once for each environment | In the running release's Compose directory |

Compose has a timing rule of its own. Its command stops running sandboxes, so run it only when no session is running.

On Kubernetes, each environment needs its own Helm release name, namespace, and sandbox values file in a command of this shape:

```bash
helm upgrade cma kubernetes/chart --namespace cma -f cma-values.yaml --wait
```

Neither column applies yet if the deployment runs 0.17.x or earlier. In that case the limit comes back only after another upgrade. A recent database restore also delays it until your usual idle limit has gone by.

On either platform, copy the files that you want to keep before touching the setting. Sessions kept accumulating idle time during the days without cleanup, and each one that is over the limit can lose its `/workspace` files within minutes of the change.